A designer is eager to ship a branded meeting screen in her company's iPhone app, while the Android and Mac builds have yet to prove that users can even join a call. The tech lead has to decide what comes first.

The "Native Meeting SDK Multi-Platform Delivery" use case in the partner-built Zoom plugin for Claude sets the order. Step two of its typical flow is to validate the default UI join/start baseline on each platform, confirming that joining and starting a meeting work with the default interface. Step three is to add platform-specific custom UI features only after baseline parity, meaning every platform has reached that same baseline. The flow exists to keep behavior consistent across Android, iOS, macOS and Unreal, so under it the branded iPhone screen waits until the other clients pass the default join and start checks.